A developer building a contract-summary tool on Claude Opus 5.6 sets up a chain of backup models for declined requests. He pictures it as a relay, where each model must be allowed to hand off to the next, and he checks each pair in turn.

The Claude API validates a `fallbacks` list differently. Every entry is compared with the permitted fallback models of the model named in the request, and the entry before it plays no part. For Claude Opus 5.6 that set is `claude-opus-5-5`, `claude-opus-5` and `claude-opus-4-8`, so each entry in his list has to be one of those three.

Access matters as well. A model that he can't access counts as not permitted, even when it appears in the set for Claude Opus 5.6. He should build the list from permitted models that he can actually call.